# Decision guide: `default_model` or `model_access`?

The Compliance API's effective organization settings response (GET `/v1/compliance/organizations/{organization_id}/settings`) has two settings about models. Pick by the question you are asking.

**What do new conversations start with?** Read `default_model`, the organization-wide default model and effort level. It is left out when the organization has no single default or when the default is not a publicly available model.

**Does that default override what members picked before?** Stay in `default_model`. `enforced` covers members who chose another model earlier. `effort_level_enforced` covers members who chose a different effort level, for new conversations that use the default model.

**Is a given model turned on, and is its effort capped?** Read `model_access`, which has one entry for each model that is publicly available without separate approval. An entry names the model in `api_name`, reports in `enabled` whether it is on for the organization, and gives the organization-wide effort ceiling in `max_effort_level`: `low`, `medium`, `high`, `xhigh` or `max`, or null when no limit is set.

**What does one specific member get?** Neither setting settles this.

- For the starting model, a custom role's default takes the place of the organization's for that role's members, and efficient mode or the model router takes its place in unified Chat and Cowork. An enforced default can still be affected by the product and other settings.
- For availability, custom roles, offers the organization redeemed, and efficient mode and the model router in unified Chat and Cowork all play a part. A member with the model router on can use some models in Chat and Cowork at any effort level, even models that `model_access` turns off or limits. Similar exceptions can exist in other products and features.